A bill of $8 to $15 USD covered one task when Anthropic added up list-price charges request by request, assuming that prompt cache entries last 5 minutes. Three models fell in that range at `high` effort: Claude Opus 4.7, Claude Opus 4.8 and Claude Opus 5. For Claude Opus 4.7, the output cap was where 11 attempts ended, out of a total of 148. The benchmark was Terminal-Bench 3, a public terminal-agent test that Anthropic ran on Claude Managed Agents in August 2026.